Screen sharing on Safari in the Zoom Meeting SDK Web's Client View requires Safari 17+ with macOS Sonoma. Without that combination, the screen share option is missing. The troubleshooting guide in the partner-built Zoom plugin (anthropics/knowledge-work-plugins) offers two ways around the requirement: build with Component View, the SDK's other view, which works with earlier Safari versions, or instruct users to switch to Chrome or Edge.